**Q: I ran into `api_key_requester_unconfirmed` and `user_profile_cleared` while writing admin tooling. Where do these belong, and when did the TypeScript SDK pick them up?**

Both are error codes added in version 1.15.0 of the Anthropic TypeScript SDK, released on 2026-11-30. `api_key_requester_unconfirmed` was added to the Admin API, and `user_profile_cleared` was added to workspace updates, so handle the second one in the code that updates workspaces.

That release had a third item for anyone who pulls spending data: error codes for cost report size limits. Use 1.15.0 or later if you want the SDK to include these codes.